**Invalid values in a Claude Desktop bootstrap response**

A bootstrap server is an HTTPS endpoint, hosted by an organization, that returns each user's Claude Desktop configuration as JSON. An invalid value in that response, such as a value of the wrong type, is not always ignored, because the app can apply a restrictive value in its place. For example, an invalid `isLocalDevMcpEnabled` counts as `false`. Two values fall outside this rule: `null` and the empty string count as unset, not as invalid.